When a Model Context Protocol (MCP) client requests a task for an individual tool call by setting the `task` parameter on `CallToolRequest`, and the server works with `tasks/result`, `tasks/get`, `tasks/cancel` and, if supported, `tasks/list`, the two are following the legacy experimental tasks flow. SEP-2663, created on 2026-04-27, ties this behavior to protocol version `2025-11-25` combined with the legacy `tasks.*` capability. The rules come from the `2025-11-25` specification, and the Tasks extension defined by that SEP plays no part.